**Weak and strong wording compared: titles, meta descriptions and body text**

`content_rewrite.md`, a reference for the seo-ai-visibility skill in Anthropic's small-business plugin (anthropics/knowledge-work-plugins on GitHub), teaches writing that serves a customer and survives accurate quoting by a machine. It argues that these goals coincide more often than the SEO industry admits. Its paired examples, written for an HVAC business called Okonkwo Mechanical, show the approach at three levels.

**Page title**

```
Bad:   Home | Okonkwo Mechanical | Your Trusted HVAC Partner Since 2009
Good:  Commercial HVAC Service in Bergen County NJ | Okonkwo Mechanical
```

The good version puts the searched-for service and place first and the business name after. The guide asks for a title that is under about 60 characters, is unique, says what the page is, and leads with the thing being searched for.

**Meta description** (the short summary attached to a page)

```
Bad:   Okonkwo Mechanical provides HVAC solutions to residential and
       commercial customers with quality service and competitive pricing.
Good:  HVAC repair, installation, and maintenance across Bergen County.
       Tune-ups from USD 89. Emergency service 7 days. Family-owned since 2009.
```

Here the limit is about 155 characters. The text should read like a person and hold a reason to click, which the good version supplies through named services, a starting price and emergency availability.

**Body sentences**

| Quotable | Not quotable |
|---|---|
| "We work in Hackensack, Paramus, Teaneck, Englewood, and Fort Lee." | "Proudly serving the tri-state area." |
| "Emergency service, 7 days, usually on site within 2 hours." | "Fast, reliable response when you need us most." |

The left column follows the guide's pattern of a specific, checkable fact in a complete sentence. The right column leans on adjectives, which the guide regards as unquotable since a machine cannot verify them and a customer cannot act on them.